After an infrastructure-as-code refactor renamed several IAM roles, a solar-panel monitoring company saw no warnings about its Claude data bucket and took that as good news. Four days later, the bucket's recorded check time still showed the day before the refactor.

A frozen timestamp is the sign that Anthropic's daily check of customer-owned storage is reaching no result. While that lasts, `status.last_checked_at` stops moving and `status.healthy` stays unchanged. The organization webhook events `external_storage.failed` and `external_storage.recovered` (beta, Claude API) might both be missed until a check reaches a result.

A removed or changed IAM role can cause this, so the company should check the roles that give Anthropic access. To catch it sooner, a scheduled job can call `GET /v1/organizations/external_storage/{external_storage_id}` with the `anthropic-beta: efs-2026-10-01` header and alert when `status.last_checked_at` goes stale.